**How do I tell an agent which arguments my operation takes?**

An operation that your code performs for a Claude Managed Agents (beta) agent needs a label, an explanation and a schema of its arguments. Here a weather lookup requires one string, a city name:

```json
{
  "type": "custom",
  "name": "get_weather",
  "description": "Get current weather for a location",
  "input_schema": {
    "type": "object",
    "properties": {
      "location": {"type": "string", "description": "City name"}
    },
    "required": ["location"]
  }
}
```

That object is a custom tool entry, and it belongs in `tools`. Passing it as the sole entry to the Python SDK's `client.beta.agents.create(name="Weather Agent", model="claude-opus-5-6", tools=[...])` yields an agent without any built-in tools.